The maintainer of a Java ticket-triage service for a sports venue has been asked to move to the Claude API dated `2026-10-21`. The service runs on an SDK release from before 3.0.0, and he has been looking through minor updates in that older line for one that makes the switch.

Every request to the Claude API uses an API version. With the Anthropic Java SDK, that is the API version that was current when the SDK's major version was released. Moving to a new API version therefore means upgrading to a new major SDK version. Version 3.0.0 is the first to use `2026-10-21`, so the service needs the 3.x line, for example in Gradle:

```kotlin
implementation("com.anthropic:anthropic-java:3.27.0")
```

The guide titled "Migrating to API version 2026-10-21" explains how to carry out the upgrade.